Claude Managed Agents has four core primitives. The Agent (ID prefix `agent_…`) is a reusable, versioned config of model, system prompt, tools, MCP servers, skills and multiagent roster. The Environment is where sessions run, either an Anthropic cloud sandbox or self-hosted, and it is not versioned. The Session (`sesn_…`) is one running agent instance in an environment, holding conversation history and sandbox state. Events are bi-directional messages: the client sends `user.*` and `system.*` events and receives `agent.*`, `session.*` and `span.*` events.